**Q: Do we have to file a request with Anthropic to get a second tenant admin for Claude for Government, and how long is the wait?**

No request is needed. Adding a tenant administrator in Claude for Government is self-service and requires no action from Anthropic. An existing tenant administrator does it on the Admins page of the tenant admin portal, by selecting the person in the **Add admin** section, clicking **Grant admin** and confirming.

There is no waiting period either, because the change takes effect immediately. The new administrator gets the tenant admin view the next time they load the portal. Anthropic does need to step in if the only tenant administrator leaves the agency or loses account access; in that case you contact Anthropic to have a new one appointed.